**Briefing: the Fiscal.ai connector for Claude**

**What it is.** Fiscal.ai appears among the connectors in the Claude marketplace, where its entry carries an "Add to Claude" link. The entry's tagline reads "Clean Public Equity Fundamental Data". Fundamental data is information on a company's reported financial performance, and public equity refers to shares in publicly traded companies. The listing describes the offer as institutional-grade financial data that a user reaches from inside Claude.

**What it is for.** Equity research, the analysis of companies and their shares, is the use that the listing names. It pairs Fiscal.ai's fundamental data with market quotes, which are the prices at which shares trade, and says that those quotes are both historical and current. The listing's claim is that this combination "enables grounded, audit-ready equity research with unmatched speed."

**Which tools it provides.** Two tools come with the connector:

- `api_docs`
- `execute_code`

**How to read the claims.** The phrases "institutional-grade", "audit-ready" and "unmatched speed" are the wording of Fiscal.ai's marketplace listing, and anyone repeating them should attribute them to it. The tool names `api_docs` and `execute_code` are identifiers, written in lowercase with an underscore.